The formatting standards reference of the pitch-deck skill, part of the Pitch Agent plugin in Anthropic's anthropics/financial-services GitHub repository, sets four rules for pasting Excel tables into PowerPoint. Only the formatted table goes onto the slide, with source data and calculations left out. The table is then resized so it occupies its full designated section. Column widths are adjusted so that no text is truncated. Finally, the formatting is checked for preservation, because colors, borders and fonts may need adjustment.